Deeply nested objects with optional fields compound the complexity of a schema in Claude structured outputs, the feature that constrains output to a JSON schema. When a schema is too complex to compile, flatten its structures where possible. If issues persist although the schema is valid, [contact support](https://support.claude.com/en/articles/9015913-how-to-get-support) and include the schema definition.